The context window of Claude Sonnet 5.5 is 1M tokens. Input can be text and images, and output is text. Measured with the current tokenizer, which was introduced with Claude Opus 4.7, 1M tokens comes to roughly 555k words or 2.5M Unicode characters. That is less text than models before that tokenizer fit into the same token count, which was about 750k words.